Fourteen model IDs are listed as supporting async tools, the Claude Messages API feature for answering a slow custom tool call with `status: "running"` and sending its outcome later. Grouped by family:

- Fable: `claude-fable-5-2`, `claude-fable-5-1`, `claude-fable-5`
- Mythos: `claude-mythos-5-2`, `claude-mythos-5-1`, `claude-mythos-5`
- Opus: `claude-opus-5-6`, `claude-opus-5-5`, `claude-opus-5`, `claude-opus-4-8`
- Sonnet: `claude-sonnet-5-6`, `claude-sonnet-5-5`, `claude-sonnet-5`
- Haiku: `claude-haiku-5-5`

Models older than Claude Opus 4.8 return a 400 error for a request with the wait tool, a running result or a late result.